The `thinking` parameter of the Claude API takes a different shape depending on the model. Claude Fable, Mythos 5/5.1/5.2, Opus 4.6 and later, and Sonnet 4.6 and later use `thinking: {type: "adaptive"}`. Older Claude models use `thinking: {type: "enabled", budget_tokens: N}` instead, where `N` is a token budget. A Python SDK request to Claude Opus 5.6 uses the adaptive shape:

```python
with client.messages.stream(
    model="claude-opus-5-6",
    max_tokens=64000,
    thinking={"type": "adaptive"},
    messages=[{"role": "user", "content": "Analyze this problem"}]
) as stream:
    for text in stream.text_stream:
        print(text, end="", flush=True)
```